# Troubleshooting: a Claude Code prompt hook does nothing on permission events

**Background.** A prompt hook (`type: "prompt"`) does not execute Bash. Claude Code passes your prompt and the event's input to a Claude model, receives a structured JSON decision, and acts on it automatically. The verdict in that JSON is the `ok` field. Two permission events accept prompt hooks but do not respond to that verdict the way people expect.

## Symptom 1: the model says no on `PermissionRequest`, but the request is not denied

**Cause.** On `PermissionRequest`, `ok: false` does not deny the request.

**Fix.** Replace the handler with a command hook, which is a shell command, and have it return `hookSpecificOutput.decision.behavior: "deny"`.

## Symptom 2: a hook on `PermissionDenied` changes nothing

**Cause.** The denial has already happened by the time this event fires, so `ok: false` has no effect. The event reads exactly one output, `hookSpecificOutput.retry`, and a prompt hook cannot set it.

**What will not help.** Changing `type` to `"agent"` does not solve the problem, because agent hooks cannot set `retry` either.

**Fix.** Use a command hook and return `retry` from it.

## When the symptom appears on another event

The same remedy applies whenever a prompt hook's yes-or-no verdict is too coarse. A command hook can return the decision control fields that are specific to each event, and it is the tool to use for finer control on any Claude Code hook event.